The tldraw plugin, which lets users draw and diagram with Claude, has six tools named on its Claude marketplace listing:

```
diagram_drawing_read_me
create_shapes
update_shapes
delete_shapes
read_checkpoint
save_checkpoint
```

Three of the names end in `_shapes` and two end in `_checkpoint`. The remaining one, `diagram_drawing_read_me`, comes first in the list.